Two quality checks guard the teammates in a game studio's Claude Code agent team. One refuses to let a teammate stop until the tests pass. A broken test fixture now makes that impossible, and the build engineer wants a second check that can overrule the first and let the teammate rest.

Both checks are `TeammateIdle` hooks, handlers that Claude Code runs when an agent team teammate is about to go idle after its turn. The overriding hook returns this JSON:

```json
{"continue": false, "stopReason": "Test fixture is broken; stopping until it is repaired."}
```

With `"continue": false`, the teammate goes idle even when another of the engineer's `TeammateIdle` hooks blocks. The `stopReason` text shows up in that teammate's transcript, so anyone reading it later can see why the work ended.